A support engineer named Gareth pastes an old help-center link into Claude Code and asks what the article says about refunds. Claude replies that the address redirects somewhere else, gives the new URL and stops without describing the article.

This is how WebFetch, the tool Claude Code uses to look something up on a web page, handles certain redirects. When a redirect changes the host by more than adding or dropping `www.`, WebFetch returns the new URL and no page content. A move from `example.com` to `www.example.com` doesn't trigger this behavior, while a move from `help.example.com` to `support.example.org` does.

Gareth doesn't need to open a browser and paste the text. He asks Claude to fetch the new URL, and WebFetch then makes a request to the address that the redirect pointed to.